**Tools with different kinds of results, side by side (Claude Agent SDK)**

An agent's custom tools often need to answer in different ways. One may have to explain a failure in its own words, a second may hand back a picture or a file, and a third may produce JSON for a program to read. With the Claude Agent SDK, these tools can share a single in-process MCP server, the one built by `create_sdk_mcp_server` in Python or `createSdkMcpServer` in TypeScript. The failing tool returns `isError: true` with its message, the picture or file tool uses `image` or `resource` blocks in its content array, and the JSON tool sets `structuredContent` on its result.